One default model has to work for every customer of a help-desk macro generator, whichever cloud they deploy on, and agents must see step-by-step notes everywhere. The newest customer runs on Microsoft Foundry (hosted on Azure).

That platform sets the limit. Progress updates, the notes Claude writes between tool calls, are in beta there on three models only: Claude Opus 5.5, Claude Sonnet 5.6 and Claude Sonnet 5.5. No other supported platform has a shorter list. Claude Sonnet 5.6 falls out of a cross-cloud default because Amazon Bedrock's list omits it. That leaves Claude Opus 5.5 and Claude Sonnet 5.5, the only models listed for progress updates on every supported platform.

With either, set `thinking.display` to `"updates"` on the Messages API and send the beta `thinking-display-updates-2026-08-18`. On Amazon Bedrock (bedrock-runtime), it goes in the request body's `anthropic_beta` array.